**Reply to an internal ticket: "The transcript is missing things"**

Thanks for the report about your Compliance API export of local sessions, the Claude conversations that users in our Claude Enterprise organization run on their own machines. Your four examples have four separate explanations.

*The config file you saw in the developer's folder.* Capture takes place on Anthropic's servers as the client's requests reach the Claude API. Nothing is installed on the device, and nothing extra is collected. The transcript reflects what Claude was asked and what it returned, with file and network activity visible only in tool calls and results. A file the session never sent cannot be there.

*The screenshot.* Transcripts carry file contents as text only, through tool calls. A local transcript substitutes a placeholder for other content, and a remote (cloud) transcript leaves it out. OpenTelemetry logging records file paths, and Claude Code has an optional, size-capped setting to capture contents.

*The pages that failed on Tuesday.* We use customer-managed encryption keys, so local transcripts are encrypted under our key and ordinarily returned as usual. When the key is unusable (disabled, revoked, or unreachable, for instance), the messages endpoint responds 503 Service Unavailable for affected pages. It never reports those messages as `not_captured`, and list and metadata calls keep working. A 503 can also come from any of the three local endpoints while listings or captured content are temporarily unavailable, so check which calls failed.

*The 404 a colleague mentioned at another company.* The message `Local sessions are not available.` comes from all three local endpoints when local sessions are not available to the parent organization.